The `ant` CLI resends failed requests on its own and offers no option to switch that off. As with the SDK, only the last response is visible, so a Claude Plugins API upload may have been stored by an earlier attempt even when the final status means that nothing was stored. If that final response is a `429`, or a `409` without an `error_code`, find out whether the upload was stored before sending it again.